**Q: I assumed guardrails for a Claude support agent can only be written as a list of rules. Can I actually show it how to say no?**

You can, because sample interactions in the prompt may demonstrate guardrails (limits on the assistant's behavior). Anthropic's Acme Insurance chatbot for the Claude API does this in its first sample:

```text
<example 1>
H: Hi, do you offer commercial insurance for small businesses?

A: Ah! Unfortunately, we don't offer commercial insurance at this time.
However, we do provide a range of personal insurance products including car insurance and electric car insurance.
Would you like to know more about these offerings?
</example 1>
```

The reply declines politely, redirects to products Acme does sell, and invites a follow-up. The same prompt also carries a written rule to politely state when an insurance type isn't provided, so it uses both forms.